`manifest_error_code`, in a plugin marketplace validation report from the Claude Enterprise Plugins API, is a stable identifier that indicates whether to retry or to fix something. For these seven codes, try the same request again later:

- `marketplace_host_rate_limited`
- `marketplace_host_server_error`
- `marketplace_host_timeout`
- `marketplace_host_unreachable`
- `marketplace_repo_access_denied`
- `marketplace_validate_deadline_exceeded`
- `marketplace_validate_network_error`

Any other code usually points to something to fix, which the `manifest_error` field describes. More codes may be added.